**Q: My lab report is due Friday and the marking criteria make no sense to me. If I use the Studytote plugin in Claude, will it write the thing for me?**

No. The relevant part of the Studytote plugin is the assignment-coach skill, and its description says it helps a student "without doing the work for them." What assignment-coach does is help you understand the assignment or homework task, make sense of its rubric (the marking criteria you are struggling with), and plan how to tackle it. It is meant for when a student asks about a specific piece of work, such as an assignment, an essay or a lab report, so your situation fits. Expect help with interpreting and planning, while the writing stays with you.